**Manual mode: links on a fetched page**

In Manual mode, a Cowork task on your computer lets Claude follow some links from a page it already fetched without asking. Only links to the same site as the fetched address qualify. If that address redirected to another site, none of the page's links qualify. The rule describes the latest Claude Desktop version, can differ in earlier versions and cloud tasks, and doesn't apply when an organization deploys Claude Desktop with its own model provider.